The coi-serviceworker project, hosted at github.com/gzuidhof/coi-serviceworker, lets a Zoom Meeting SDK Web app enable SharedArrayBuffer, the shared-memory web API, on platforms that don't allow custom headers, such as GitHub Pages. The Zoom plugin in Anthropic's knowledge-work-plugins repository says to place `coi-serviceworker.js` in the root directory and load it first:

```html
<!-- Add before any other scripts -->
<script src="coi-serviceworker.js"></script>
```

The method adds slight overhead and requires service worker support.